**Reviewing Claude Tag activity without being an Owner**

A member who isn't an Owner of the Claude organization can still review much of what Claude Tag does, because most audit trails follow access to the surface that holds them. Someone in a Slack channel can read Claude's threads there, and someone with access to a connected service's audit log can see Claude's actions in it. The exception is the admin settings view of scheduled work, memory and network events, called the Activity page, which is reserved for Owners.